**Troubleshooting: a Java call to the Claude API returns 401**

*Symptom.* An application using the Anthropic Java SDK builds its client as shown below, and its requests come back with a 401 error.

```java
AnthropicClient client = AnthropicOkHttpClient.fromEnv();
```

*Likely cause.* The Claude API answers with 401 when the client has no credential. Work through these checks.

1. **Look at what `fromEnv()` can see.** It reads the system properties `anthropic.apiKey`, `anthropic.authToken` and `anthropic.baseUrl`, and the environment variables `ANTHROPIC_API_KEY`, `ANTHROPIC_AUTH_TOKEN` and `ANTHROPIC_BASE_URL`. The key and the token have no default, so nothing fills them in for you. The base URL alone falls back to a value, `"https://api.anthropic.com"`.

2. **Consider the other credential sources.** An empty key and token are not automatically the problem. `fromEnv()` can also pick up a credential from a CLI sign-in or from Workload Identity Federation, which means neither option has to be set explicitly. Check whether the failing machine has one of those.

3. **Check for a property hiding a variable.** If you updated `ANTHROPIC_API_KEY` and the client seems to ignore the change, look for `anthropic.apiKey` among the system properties. A system property wins over the environment variable that corresponds to it.

4. **Match the value to the method.** When passing a credential yourself, a Developer API key belongs in `apiKey()`, and an access token, such as one that federation issues, belongs in `authToken()`.

*Fix.* Supply a credential through one of these routes. To keep the settings from the environment and set the key in code, combine both styles:

```java
AnthropicClient client = AnthropicOkHttpClient.builder()
    .fromEnv()
    .apiKey("my-anthropic-api-key")
    .build();
```